**What `main.log` records for a failed connector in Claude Desktop**

The member's `main.log` records the reason when a Claude for Government connector fails to connect in Claude Desktop in two cases: the device can't reach the MCP server's address, or another program is using the callback port. A third common cause shows up elsewhere. When the sign-in provider doesn't list the redirect URI, the provider's own error page opens in the member's browser.